A managing partner has no time for pages of separate metrics before a Monday meeting and wants one compact judgment of how dependable a target's income is. The unit-economics skill in the private-equity plugin of Anthropic's anthropics/financial-services repository has Claude synthesize its findings into a revenue quality score, the fourth step of its five-step workflow.

The score is a table that rates six factors from 1 to 5, with a notes column beside each rating:

- Recurring percentage
- Net retention
- Customer concentration
- Cohort stability
- Growth durability
- Margin profile

A final row holds the overall score. The partner can read that row first and then scan the six factors to see which are strong and which are weak. The repository states that its agents do not make investment recommendations and that every output is staged for human sign-off.